Three times a day, a surf-report site has an agent summarize conditions for its beaches. The developer entered one spending limit for the recurring job and assumed that it was a pot shared by all runs. On Claude Managed Agents (beta), the recurring job is a deployment, and a deployment budget works per session: the same cap, measured at public list prices, is applied to each session that the deployment starts.

With an amount of `"200"`, which is $2 because amounts are whole US cents written as a string, the morning, noon and evening sessions are each capped at $2. The right figure is therefore the cost of a single run, not a daily total. At the cap a session pauses, but requests in progress can complete and their tool calls still run, so spend can pass it.